**Reading the text of a Claude Agent SDK notification**

Forwarding an agent's system notification to a person calls for readable text, and each notification that the Claude Agent SDK passes to a `Notification` hook callback supplies it. Some notifications also carry a `title`, though your code shouldn't count on one being present. The description itself is always under `message`. A Python callback can read it from `input_data`:

```python
async def notification_handler(input_data, tool_use_id, context):
    print(f"Agent status: {input_data.get('message', '')}")
    return {}
```